**I set `setup.enabled: false` in the Helm chart for a Claude Platform MCP tunnel. The certificate still gets generated for me, right?**

No. That value selects External mode, Helm's name for manual credential provisioning in MCP tunnels (research preview). No setup component runs, so the credential steps are yours:

1. Copy the tunnel token from the Claude Console.
2. Generate a CA and a server certificate yourself, for example with `openssl`.
3. Register the CA in the Console.
4. Supply the token and certificate to the tunnel stack (the proxy and cloudflared containers) as secrets.

Automatic generation belongs to programmatic access, `setup.enabled: true`, which requires a Workload Identity Federation rule with the `workspace:manage_tunnels` scope.